A freelance developer building an onboarding tool for a tutoring company has installed the Zoom plugin for Claude from the `anthropics/knowledge-work-plugins` repository. He needs to set up an account for each tutor and then book that tutor's first session, and he wants to know which parts of the plugin are involved.

The plugin's "User and Meeting Creation Chain" guide lists the skills needed and their order. The `zoom-rest-api` skill comes first, to create the user account. The same `zoom-rest-api` skill is used a second time, to create the meeting for that user. A third skill, `webhooks`, is optional, and its purpose is to receive the user activation event.

He can therefore cover both creation steps with `zoom-rest-api` alone. He adds `webhooks` if he wants to be notified when a tutor's account becomes active.